The price of a cache read, meaning prompt tokens served from the prompt cache, varies by model on the Claude Platform. A rate of $0.10 USD per million tokens, reduced from $0.20 USD at launch, belongs to Claude Sonnet 5.5. For a developer moving up from Claude Sonnet 5, this is the only price that changes: cache reads are halved, and every other charge for Sonnet 5.5 matches what Sonnet 5 costs.